**Pro plan. If I share a Claude Code session, who gets in?**

Potentially anyone who has the link and is signed in to claude.ai. Max, Ultra and Pro plans give a Claude Code cloud session or Remote Control session two visibility options: **Private** and **Public**. The **Team** option, which is aimed at members of a claude.ai organization, belongs to Enterprise and Team plans. With **Public**, a person you never sent the link to may be able to open the session if the link is forwarded to them and they are signed in. For cloud sessions, the **Require repository access to view your shared sessions** toggle can narrow the audience, but it is off by default.